**Worked example: from a prompt to a trade instruction with Interactive Brokers (IBKR) and Claude**

Consider an investor who has connected an Interactive Brokers account to Claude through the IBKR listing in the Claude marketplace. The investor types the sample request that the listing itself offers:

"Buy 100 shares of AAPL at a limit of $200"

Claude's part is to draft this as a trade instruction. The draft is then sent to the investor's IBKR account, and the investor's part is to review it and approve it. No order goes from Claude to the market along the way, because, as the listing puts it, Claude "never submits orders directly to the market."

The choice of AAPL carries no advice. The listing cautions that trading symbols, whether displayed or discussed, serve illustrative purposes only and are not intended to portray recommendations. It follows that caution with the words "Member SIPC."

Behind the conversation sit the integration's ten tools. Those whose names refer to the account or portfolio are `get_account_summary`, `get_account_balances`, `get_account_positions` and `get_portfolio_allocation`. Prices appear in `get_price_snapshot` and `get_price_history`, while orders and trades appear in `get_orders`, `get_order_instructions` and `get_trades`. The tenth tool is `search_contracts`.